**Decision guide: choosing a segment in the Common Room prospect skill**

Segmenting is the fourth of five save steps in the prospect skill of the partner-built Common Room plugin. It follows deduping by domain with `commonroom_list_objects`, a fit check against the seller's criteria and ICP (who the company sells to) that ends in a save-or-skip recommendation, and the save itself. A report comes last. The questions below reflect what the skill tells Claude to work through.

**Has the seller approved the write?** If not, nothing is saved or segmented. Claude first displays the records, the fields and the segment that would be written.

**Existing segment or new one?** Claude asks the seller.

**Do the seller's criteria map to Common Room filters?**
- *Yes:* Claude offers a segment built from those filters with `commonroom_create_segment`. Such a segment stays current as companies start or stop matching.
- *No:* Claude creates a segment that has no filter and adds the saved records through `commonroom_update_object`. Each call takes up to 100 records, so 250 saved records would need three calls.

**Is it a team segment?** Then more answers are needed from the seller:
- which teams the segment is for;
- which owner field matches records to reps;
- whether to pin it to each assignee's Home;
- whether to pin it to their "My segments".

The skill notes that the tool needs both pinning answers. With the replies in hand, Claude sets `personaIds`, `assignment`, `addToHome` and `addToMySegments`.

**What gets reported?** The closing report has five categories: saved, already existed, added to segment, skipped and failed.